# A conversation about authentication settings before a 0.20.0 upgrade

A new administrator inherited a self-hosted Claude Managed Agents deployment on 0.16.0 and reviewed its settings with a colleague.

**Administrator:** Our `default_role` is `admin`. Can that stay?

**Colleague:** No. Release 0.20.0 doesn't start if everyone gets `admin`, whether through `default_role` or through a group pattern such as `*`. Grant it to named groups only, and tell the others that a lower role shows them only what they created.

**Administrator:** CI jobs sign in through GitHub Actions.

**Colleague:** Other organizations share that issuer, as they share Google's. Limit who gets a role, or the server might not start, or strangers might be able to sign in.

**Administrator:** The second issuer is internal, and its `issuer_url` begins with `http://`.

**Colleague:** That stops the server too, so move the issuer to HTTPS. A secret manager address has the same rule, including in variables such as `AWS_ENDPOINT_URL`. Since we're leaving 0.16.0, also look for an `@` after the host. In `ANTHROPIC_BASE_URL`, an AWS endpoint, or a credential profile's `base_url`, write it as `%40`. For an `issuer_url`, ask the identity provider for an address without one.

**Administrator:** The server API key reads `<pick-a-strong-server-api-key>`.

**Colleague:** That's the sample value, and it's publicly known. Replace it, because 0.20.0 won't start with it.

**Administrator:** So a clean startup means we're done?

**Colleague:** Not entirely. We run a service that verifies agent tokens, and its rules must be updated for the new claims. If we leave them alone, a deny rule on `sub` lets tokens through. That item, the roles, the key, and the `http://` rule apply to anyone upgrading from 0.17.0 or earlier.